**Q: I assumed a Zoom user access token lasts all day, but my Team Chat integration started throwing "Token expired". Was I wrong?**

That assumption is mistaken. The Team Chat troubleshooting guide in the Zoom plugin for Claude, found in Anthropic's knowledge-work-plugins repository, states that user access tokens expire after 1 hour. Its fix is to implement token refresh: catch the expiry error, use the refresh token to obtain a new access token, and retry the request with that new token. The guide's pattern looks like this:

```javascript
// Implement token refresh
if (error.message.includes('token expired')) {
  const newToken = await refreshAccessToken(refreshToken);
  // Retry request with new token
}
```